**Letting Claude search your work mail, calendar, files, and Teams chats**

A Claude for Government user who wants Claude Desktop to find an email, look up a meeting, locate a file, or read a Teams chat needs Microsoft 365 connected. The organization must have set it up beforehand. The user then goes to Plugins, selects the button beside the Microsoft 365 entry, and signs in using their Microsoft work account. Access stops at items the user is already able to open. Expect that Claude may search Microsoft 365 with no approval prompt.